**Q: Old chart or new chart? I have two release archives on disk after rolling back self-hosted Claude Managed Agents on Kubernetes, and I want the idle cleanup limit active again.**

Use whichever release is running. In that release's sandbox values files, set `dispatcher.retentionDays` to the values you wrote down before zeroing them. Then, from the same release's archive, upgrade the sandbox chart once per environment with its own Helm release name, namespace, and values file:

```bash
helm upgrade cma kubernetes/chart --namespace cma -f cma-values.yaml --wait
```

Do this only when you're no longer on 0.17.x or earlier and your usual idle limit has passed since any backup restore. Copy wanted files beforehand: sessions past the limit can lose their `/workspace` files within minutes.